**Q: I'm new to this. If I wanted to study biology as a moving process and not a snapshot, what sort of project does Anthropic's Bio-Research plugin suggest?**

The plugin's scientific-problem-selection skill addresses this in Intuition Pump #4, "Static vs. Dynamic Understanding", one of its systematic prompts for generating research ideas. It lists three example projects. One is to understand growth factor signaling the way we understand turning a key in a car engine. Another is to build time-resolved cell atlases with lineage tracing through entire development. The third is to follow metabolite flux through pathways in real time. The skill then asks which dynamic process in your own field is observed as static snapshots, and how you might capture its full temporal or spatial dynamics.